**Q: New to streaming with Claude. Which event tells me whether a thinking block got dropped?**

The first one, `message_start`. When you stream a Messages API request with the `thinking-binding-controls-2026-08-01` beta header, the `input_transformations` array arrives on the `message` object inside that event. The array lists thinking blocks that were dropped or failed the preserved-thinking check on models such as Claude Fable 5.2, and it is `[]` when nothing was affected. It appears a second time, in the final `message_delta`, only after a mid-stream server-side model fallback. A handler should therefore read it from `message_start` and also look at the final `message_delta` for the fallback case, without expecting it there on ordinary streams.